Now and then a reply in a chemistry-homework helper seems weaker than usual, and the developer wonders whether the agent's chosen model wrote it. The helper runs on self-hosted Claude Managed Agents with the `anthropic` inference provider, which is the Claude API.

Model fallback is one possible explanation. When a safety classifier declines a request, another Claude model can answer it instead. The server asks for this server-side fallback by default, so the developer never had to turn it on. Anthropic picks the fallback model, and it might be less capable than the one the agent names.

There are limits on where this happens. The server doesn't request fallback for agents that pin an inference region with `inference_geo`, and with providers other than `anthropic` a declined request ends the turn with a refusal. Setting `inference.model_fallback` to `false` and applying the change turns fallback off.